Showing a reply token by token while also showing what the agent is doing takes two channels. Answer fragments arrive as `event_deltas` token previews on a held session event stream, and `thread.post()` writes them back onto the HTTP response that is still open. Tool calls and thinking go another way: `TurnHooks.activity` feeds them to the `/api/activity` server-sent events (SSE) stream, which drives a live feed on the page. This design, with previews always turned on and an Opus analyst equipped with web search and fetch, belongs to the Chat SDK × Claude Managed Agents quickstart in anthropics/claude-quickstarts.